**How JetBrains judged Claude's output: three kinds of evidence**

Anthropic's customer case study on JetBrains, the maker of integrated development environments, supports its account of Claude with different kinds of evidence for different tasks. JetBrains integrated Claude into its suite of development tools for documentation generation, user-driven refactoring and agentic workflows. The case study does not identify the Claude model version involved.

The first kind of evidence is a text score. For documentation, JetBrains used chrF score, a measure that evaluates text similarity and quality. On JetBrains' internal benchmarks, Claude's documentation generation came out 19% better than that of a popular frontier LLM, which the case study leaves unnamed.

Syntactic correctness is the second kind. AI Director Vladislav Tankov said that when JetBrains implemented Claude for in-editor code generation, the result was 100% syntactically correct code on multiple datasets, and that JetBrains had not seen this with any previous model. The figure applies to that feature, those datasets and the syntax of the generated code. Tankov also made the broader statement that Claude consistently outperformed other models in JetBrains' coding applications.

The third kind is a named example with no number attached. Under agentic workflows, the case study said that Claude excelled in complex scenarios and cited applying GraalVM to a Gradle project, describing it as "a notoriously complex task."

A reader quoting these results can keep them distinct by origin: the 19% figure is from JetBrains' internal benchmarks, the 100% figure is Tankov's statement, and the GraalVM example is the case study's own description.